An IT analyst is cataloguing the integrations his company might add to Claude and wants a count of the individual operations each one exposes. For Webex for Claude, the marketplace listing of the Webex Suite MCP, the count is 21 tools, a tool being one named operation on the listing. They fall into two groups by prefix. Five begin with `vidcast-` and concern Vidcast videos; `vidcast-search-videos` is one of them. The other sixteen begin with `webex-`, among them `webex-list-meetings`, `webex-search-messages` and `webex-upload-file`. In his spreadsheet he can record the Webex Suite MCP as 21 tools in total, five for Vidcast and sixteen for Webex, and sort them by prefix alone.